Memory Stores in the Console at platform.claude.com is where a Claude Managed Agents memory store can be inspected in a browser. Selecting a store there lets a user browse its file tree and its edit timeline. The "Agents that remember" workshop from Code with Claude 2026 has participants open Memory Stores → `cwc-memory`, the store they created earlier, as the Console version of its debug step. A memory store is a persistent, filesystem-like store that an agent reads and writes across sessions.